**Payload of a Claude Tag identity token sent to a gateway**

The identity token is the signed JWT that Claude Tag sends through Federated agent access in place of a stored credential. This decoded payload, with made-up IDs, goes to a gateway registered as `https://gateway.example.com` for a request from one Slack channel. A real token may carry opaque claims beyond these, and a verifier ignores them.

```json
{
  "iss": "https://identity.anthropic.com/agents",
  "sub": "wimse://identity.anthropic.com/org/org_01Hx7rQkPzT9sN3mVbJw2eYd/agent/cagt_01Mz4kVnXr8TqWb2pLsJ7hYe",
  "aud": ["https://gateway.example.com"],
  "iat": 1756600000,
  "nbf": 1756599985,
  "exp": 1756600600,
  "jti": "MX4KT2R7WBH5QZ3NDJ6PVA25FC",
  "tenant": "org_01Hx7rQkPzT9sN3mVbJw2eYd",
  "agent_id": "cagt_01Mz4kVnXr8TqWb2pLsJ7hYe",
  "profile_id": "capp_01Qw9tHnKj5Rz3mXb7PvL2cY",
  "platform": "slack",
  "slack_workspace_id": "T01HX7RQKPZT",
  "slack_channel_id": "C01MZ4KVNXRT"
}
```